**The JSON summary of an MCP Inspector load test**

The JSON summary reports the outcome of an MCP Inspector load test, which calls a server repeatedly and concurrently. Its fields include the run's `tool`, `concurrency` and `durationMs`; the counts `requests`, `ok`, `toolErrors` and `errors`; `errorRate`, `elapsedMs`, `throughput` and `okThroughput`; and the message tallies `errorMessages` and `toolErrorMessages`. Two latency objects, `latencyMs` and `errorLatencyMs`, hold the same eight keys:

```json
"latencyMs": {
  "min": 2.1,
  "mean": 14.5,
  "p50": 12.9,
  "p90": 22.4,
  "p95": 30.7,
  "p99": 61.3,
  "p999": 140.2,
  "max": 212.8
}
```